An operations analyst runs long desktop tasks with many turns and worries that the conversation history will keep growing. The computer-use-best-practices demo in anthropics/claude-quickstarts addresses this with `enable_autocompaction`, which is `true` by default.

The setting uses the server-side feature `compact_20260112`. Once input tokens cross the threshold in `autocompaction_trigger_tokens`, the server summarizes the older context. The summarizing happens on the API side and not on his machine.

Two limits matter to him. The demo applies autocompaction only on supported models, which it lists as Sonnet/Opus. It is also a first-party-only beta feature, so it cannot be enabled with the Vertex or Bedrock providers. To compare a run without it, he overrides the field:

```bash
CU_ENABLE_AUTOCOMPACTION=false python -m computer_use "open TextEdit and type hello world"
```